Programmatic tool calling on the Claude API depends on the code execution tool, which supplies the container where Claude's tool-calling code runs. The tool version must be `code_execution_20260120` or later. In a Python request to `client.messages.create`, the code execution tool is declared as an entry in the `tools` list:

```python
{"type": "code_execution_20260120", "name": "code_execution"}
```